For a ham-radio logbook written in Rust, the hobbyist who built it has already added the `anthropic` and `tokio` crates and now needs one working request to Claude. With Anthropic's Rust SDK, which is in beta, a first Messages API call to Claude Opus 5.6 looks like this:

```rust
use anthropic::{
    Client,
    types::messages::{MessageCreateParams, MessageParam, Model},
};

#[tokio::main]
async fn main() -> anthropic::Result<()> {
    let client = Client::from_env()?;
    let params = MessageCreateParams::builder()
        .model(Model::ClaudeOpus5_6)
        .max_tokens(1024)
        .messages([MessageParam::user("Summarize tonight's radio contacts")])
        .build();
    let message = client.messages().create(params).await?;
    println!("{}", message.text());
    Ok(())
}
```

`Client::from_env()` creates the client. The builder on `MessageCreateParams` sets the model, a `max_tokens` of 1024 and one user turn made with `MessageParam::user`. The request goes out through `client.messages().create(params)`, which is awaited, and `message.text()` returns the reply for printing. Because `main` returns `anthropic::Result<()>`, the `?` operator can pass errors up from both the client setup and the request.